**I'm laying out a talk-show style scene in a Zoom immersive app. What are my coordinates measured against, given that people have different window sizes?**

In the immersive mode of the Zoom Apps SDK's Layers API, coordinates are CSS pixels relative to the meeting canvas, with automatic scaling for different window sizes. That is how the Layers API reference in the Zoom plugin from Anthropic's knowledge-work-plugins repository describes it. Immersive mode is the view started with `runRenderingContext({ view: 'immersive' })`, and (0, 0) is the canvas's top-left corner. The same reference adds that when the Zoom meeting window is resized, an immersive app must move and resize its participants and images. Camera mode differs, using raw pixels relative to the `renderTarget` dimensions.